**Which import gives typed search result blocks in Python?**

Python developers who prefer typed constructors for retrieved content need one import line from the Anthropic SDK. One helper wraps a document's `source`, `title`, `content` and `citations` into a `search_result` block for the Claude Messages API. The other makes text blocks, used for the passage inside a result and for the question handed to `client.messages.create`. They are `SearchResultBlockParam` and `TextBlockParam`.

```python
from anthropic.types import TextBlockParam, SearchResultBlockParam

passage = TextBlockParam(type="text", text="Parking is free after 7 p.m.")
result = SearchResultBlockParam(
    type="search_result",
    source="kb://venue-parking",
    title="Parking",
    content=[passage],
    citations={"enabled": True},
)
question = TextBlockParam(type="text", text="Do I pay for parking at 8 p.m.?")
messages = [{"role": "user", "content": [result, question]}]
```